The revoke-and-compare steps for a Claude Enterprise MCP tunnel run once for each setup token, and not at all if no setup token was created for the tunnel. An Owner revokes the token, you print the certificate authority (CA) fingerprint of each install, and the Owner matches those fingerprints against **Certificates** on the tunnel's page. The comparison is needed because a CA that the token added is still on the tunnel after revocation.